**Seeing every result, or only the flagged ones, before it reaches the channel**

When Claude Tag draws on your own claude.ai email or calendar (your personal connectors) for a Slack channel request, you decide how much you see before anything goes public. You can preview each result, or preview just those that a private-or-sensitive-content check flags while the others post straight away. Anything held appears in your original thread once you approve it. Full preview comes from choosing **Allow with review**; flagged-only preview comes from choosing **Allow**.